On a used-car marketplace, a lead agent hands listings to a cheaper helper agent for spec extraction. The developer put the rule "give mileage in kilometers" in the lead's instructions and enabled web search there, expecting the helper to inherit both, along with the lead's pricing.

None of that carries over. In a Claude Managed Agents (beta) multiagent session, a roster entry such as `worker.id` in `"predefined_agents": [worker.id, {"type": "self"}]` merely points at another agent. The worker runs on the `model`, `system` and `tools` of its own definition. A standing kilometer rule therefore goes in the worker's `system` prompt, and `web_search` has to be enabled in the worker's `tools`.

Billing follows the same line: a worker on `claude-haiku-5-5` has its tokens charged at Claude Haiku 5.5 rates, even under a `claude-opus-5-6` coordinator. The `{"type": "self"}` entry differs, as its copies share the coordinator's model, prompt and tools.